**Q: Our university wants to roll out Claude campus-wide. Which product is that, and who on our side would actually run it?**

The product is Claude for Education, Anthropic's offering for universities. A university's Claude for Education account is set up and managed by people in three roles: Admins, Owners, and Primary Owners. Their work includes configuring single sign-on (SSO) and user provisioning, choosing which Education features to turn on, and handling administrative controls such as audit logs and data retention. Students, faculty, and other users of the account don't do the setup. They have a separate Claude Help Center article, "FAQs on using Claude for Education at your university," for their own questions.